**Q: Am I remembering correctly that Claude Duet had a research preview? If so, what has changed since then?**

You are remembering correctly: Claude Duet, Anthropic's proactive agent app for busy professionals, had a research preview. Anthropic says the app has evolved since that preview, and it lists the changes as better follow-through, smarter check-ins and suggested tasks, and deeper integration across Claude products. These improvements are Anthropic's own characterization. They were among the topics planned for the live webinar "Meet Claude Duet: Your Proactive Agent for Work," scheduled for Dec 17, 2026, where the team intended to show the latest capabilities added since the research preview.